# Four extraction models compared in the Claude for Healthcare contracts skill

The contracts skill (Contract Reasoning) in Anthropic's Claude for Healthcare plugin reads a corpus of contracts in a pass called the sweep. Reader agents then rescue the documents that the sweep can't finish. The skill's authors test every candidate extraction model on two adversarial corpora, with one rubric and verified answer keys:

- **Paraphrase recall** covers what a keyword reader misses, such as "carrying charge" written in place of "late fee", defined-term indirection and negation traps.
- **Amendment-chain resolution** checks whether an answer presents a superseded term as the current one. It was scored in family mode, where a contract's amendment family is read in one extraction call.

The skill's README reports these results, labelling the models opus, fable, sonnet and haiku:

| model | paraphrase recall | chain resolution | 500-doc sweep | docs needing rescue |
|---|---|---|---|---|
| opus | 100% | 91% | 389s | 0.2% |
| fable | 98% | 93% | 463s | 0.2% |
| sonnet | 84% | 87% | 565s | 9% |
| haiku | 72% | 88% | 590s | 26% |

All four timings came from one 18-core laptop at concurrency 32, so the README treats the relative shape as the signal rather than the absolute seconds.

Opus led on recall and speed, while fable led on chains. Sonnet's paraphrase gap was recovered by reader agents, reaching a measured 96%, but at roughly 4× the wall-clock time. Haiku is not recommended: rejected quotes set off retries, and the rescue pass can't see its recall misses. The "fast" model produced the slowest sweep, because weak extraction is paid for in retry rounds and rescue work.